Marta leads a small web agency and runs an agent team in Claude Code, with one teammate acting as a code reviewer. The reviewer had stopped, so Claude sent it a new message. It came back, but it no longer seemed to follow the review checklist she had written for it.

When Claude messages a stopped teammate, Claude Code can bring that teammate back without re-applying the subagent definition it was originally spawned from. Claude Code reports this with a notice that begins `Its agent definition was not restored`. Marta should look for it in the tool result of the agent that sent the message, directly after the resume report. The notice names the reason, which tells her what to fix. One possible reason is that the folder holding the definition file has no saved trust.